**"No changes recommended"**

"No changes recommended" is a possible finding of a measured latency-optimization search for a Claude API workload. The search picks two results on the eval: the fastest eligible configuration that costs no more per task than today's setup, and the fastest eligible one within the cost limit. When the baseline, meaning the current setup, turns out to be both of those results, the search reports this finding.